**New to GTM here. If I need to add a tag, what would PaidSync's tag-building skill actually plan out for me?**

According to PaidSync's listing, the `gtm-tag-build` skill plans a new Google Tag Manager (GTM) tag end to end. It belongs to the Google Tag Manager Skills by PaidSync.ai plugin in the Claude marketplace. The plan includes the event your site must push, the trigger, and the data layer variables. It then covers the tag itself, with its settings and its consent requirement, plus a test in preview mode. PaidSync says the plugin's skills ask for your approval before any change.